Internally the product is called "hk-web-v2", but hikers know it as a trail-conditions board named Ridgeline Reports. Its developer is registering it so that people can log in with Claude accounts, and she nearly types the internal name into the first box.

That box, **App name**, holds the name that users see when they approve a sign-in, so "Ridgeline Reports" goes there. The form is on the **OAuth apps** page of the Claude Console, behind **Create**, and it sets up signing in with Claude, a beta feature.

Two other fields need a choice. Under **What the app can do**, she selects only **Sign in with Claude for individuals**. Under **Authentication mode**, she picks the client type, confidential or public. Her board runs on its own server, which makes it a confidential client.